**Could a massive batch of web-searching requests eat my whole organization's search rate limit on the Claude API?**

The platform guards against that. In the Message Batches API, which processes many Messages requests asynchronously, the batch worker throttles calls to the `web_search` server tool on a per-organization basis. The purpose is to stop highly concurrent batch processing from exhausting the web-search rate limit that your organization has. Throttled requests are retried by the batch on its own. The trade-off is time: when a batch is very large and relies on web search, it might take longer to complete, so leave some slack in any schedule that depends on its results.